**Our database already stores Slack workspace IDs. Can I use them directly when requesting a Claude Tag Bundle target, to avoid storing anything new?**

You'll need to store more. A Bundle target, the record of one Bundle attached to one Slack channel or workspace, has its own opaque ID. That ID is never the channel's or workspace's ID, so a Slack ID can't stand in for it.

Save two values per attachment: the target ID and the Bundle ID. Requests for a target need both, and you can't recover the Bundle ID from the target later, because the target doesn't hold it. These rules apply to the Claude Tag API, which is in beta and available to Claude Enterprise organizations only.